**Can I name my coding agent "Claude Code Agent"?**

*It writes code and it's built on Claude Managed Agents, so the name seems merely descriptive. Allowed?*

It isn't allowed. The branding guidelines for partners integrating Claude Managed Agents (beta) rule out four names: "Claude Code", "Claude Code Agent", "Claude Cowork", and "Claude Cowork Agent". No exception is listed for agents that do coding work, and your product shouldn't appear to be Claude Code, Claude Cowork, or another Anthropic product. Pick one of the permitted forms instead. "Claude Agent" is allowed and is preferred for dropdown menus, "Claude" works within a menu already labeled "Agents", and "{YourAgentName} Powered by Claude" is available if your agent has an existing name.